An integration engineer at a nonprofit wants to create a document from meeting notes and later read it back. While comparing error messages with a teammate, he finds two similar permission names for the create step and can't tell which one to trust.

The partner-built Zoom plugin's MCP error reference records both from testing. The tool `create_file_with_content` worked with the scope `docs:write:import` under user OAuth. A server-to-server (S2S) runtime error, however, surfaced `docs_import:write` aliasing, so the second name showed up in an S2S error. A scope is a named permission carried by the token.

For reading, the missing-scope error for `get_file_content` named `docs:read:export`. With a user OAuth token, he checks for `docs:write:import`, the scope that worked in testing, and for `docs:read:export`.